Selecting Block unmanaged apps in Claude's Mobile app restriction setting can leave members with no mobile app at all if the organization hasn't first set up the one app that the option allows. Under that option, signing in to the allowed app through a browser still works, but links to Claude that open from it in a browser are blocked. The app in question is Claude for Intune, which is offered for iOS on Enterprise plans.